While tidying a repository for a gardening-advice website, a developer finds the Claude credential in three spots: a committed config file, the JavaScript shipped to browsers, and a system prompt where someone pasted it as a note.

All three are places that a Developer API key, the secret created in the Claude Console and sent with each request, must stay out of: source control, client-side code and prompts. The key belongs in a secrets manager, from which server code can load it. In the Claude Python SDK, that looks like this:

```python
client = Anthropic(api_key=key_from_your_secrets_manager)
```

Keys should also be rotated on a schedule. Any key thought to have leaked, as this one may have, should be disabled or deleted on the API keys page of the Claude Console (`platform.claude.com/keys/api-keys`). Disabling can be undone, and deleting is permanent.